Your agent `agent_abc123` declares an MCP server, and vault `vlt_abc123` holds the credentials for that server's URL. In Claude Managed Agents (beta, `anthropic-beta: managed-agents-2026-04-01`), the two are brought together at session creation. The body of `POST /v1/sessions` names the agent and the environment, and it attaches the vault by listing its ID in `vault_ids`.

```json
{
  "agent": "agent_abc123",
  "environment_id": "env_abc123",
  "async_tools": { "type": "enabled" },
  "vault_ids": ["vlt_abc123"]
}
```